Priya runs infrastructure for a logistics company. A teammate has sent her the identifiers of one host rule in their Claude Tag setup and asked her to check it, and she would rather not read through every rule to find it.

In Claude Tag, a Bundle can allow or block requests in the sessions that can use it, and each such entry is a Bundle Domain. The beta Organization API has an endpoint that returns just one of them, Get Bundle Domain:

```
GET /v1/organizations/claude_tag/bundles/{bundle_id}/domains/{domain_id}
```

Priya puts the Bundle's identifier in `bundle_id` and the Bundle Domain's identifier in `domain_id`. Had she wanted all the hosts that the Bundle allows or blocks, she would have called List Bundle Domains, which has the same path without `/{domain_id}` and lists them newest first by `created_at`.